On Monday a car-wash loyalty app activated its Amazon S3 bucket with Anthropic. On Wednesday a teammate changed the bucket's default encryption key while standardizing infrastructure. On Friday the first attempt to connect the bucket to a Claude workspace was refused.

Activation isn't the last inspection for customer-owned storage in Enterprise Frontier Safeguards (beta). When no workspace uses the bucket yet, Anthropic checks it again at attach time, and a default key that changed since activation leads to a refusal.

The way forward depends on the IAM roles. If they have fixed names such as `anthropic-efs-ingest`, the same bucket shouldn't be registered a second time: create a new bucket with the setup file. If the team created the roles with its own tooling, it can delete the External Storage registration, update the roles, key policy and default encryption, then register and activate again.